**Pull request: preserve the task budget when our summarizer runs**

*Scope.* This change affects the Python research agent, which uses the Anthropic SDK, `claude-opus-5-6` and task budgets (beta, header `task-budgets-2026-03-13`). A task budget is the advisory token allowance that Claude paces itself against over a whole agentic loop.

*Problem.* Our code replaces older messages with a summary. Once it does, the Claude API server has no memory of the budget spent beforehand, and the countdown resets to `total`. Supplying `remaining` on the following request continues the count.

*Change.*

```python
# Tokens spent before compaction, tracked client-side
tokens_spent_so_far = 45000

output_config = {
    "effort": "high",
    "task_budget": {
        "type": "tokens",
        "total": 128000,
        "remaining": 128000 - tokens_spent_so_far,
    },
}
```

The 45000 is the figure from Anthropic's example and yields a `remaining` of 83000. In production the agent tracks the value itself, since responses carry no remaining-budget field.

*Points for the reviewer.*

1. **The counter accumulates.** It holds the usage of every message dropped from the history up to now, across all summarizer runs.
2. **The summary stays out of it.** So does any message we still send. The server counts those tokens on its own.
3. **Only the summarizer writes to the counter.** Ordinary requests leave it untouched. Lowering `remaining` while resending history would under-report the budget, so the countdown would fall too fast and Claude would finish earlier than the budget allows.
4. **Every request reads it.** After the first summary, `remaining` goes on each call, not merely on the one that introduced the shorter history.

*Not changed.* `max_tokens` remains the enforced per-request output limit, because a task budget is a soft hint.